**`allowed_domains`, `blocked_domains` and `max_content_tokens` on `web_fetch`**

`allowed_domains`, `blocked_domains` and `max_content_tokens` are optional fields on the `web_fetch` tool config of a Managed Agents agent. The two domain fields are arrays of strings. `max_content_tokens` is an int32 number or null. They accompany the config's other fields: `type`, `name`, `enabled`, `permission_policy` and `url_sources`. The config is returned inside the `agent_toolset_20260401` entry by the Claude API's Create Agent endpoint (`POST /v1/agents`), which is in beta and takes `managed-agents-2026-04-01` in the `anthropic-beta` header.